Extra usage is an option that organizations on a Claude Team plan or a seat-based Enterprise plan can enable. It lets team members continue working with Claude and with Claude Code, the command line coding tool, after they reach their included usage limits. Usage-based Enterprise plans, including self-serve Enterprise, have no per-seat limits to go past.